**Q: Postgres. How does `/explore-data` list tables?**

It queries `information_schema.tables`. The `/explore-data` skill, which belongs to the Data Analyst plugin in Anthropic's knowledge-work-plugins repository, gives this pattern for listing all tables in a PostgreSQL schema when a data warehouse is connected:

```sql
SELECT table_name, table_type
FROM information_schema.tables
WHERE table_schema = 'public'
ORDER BY table_name;
```

The result has two columns, `table_name` and `table_type`. The `WHERE` clause restricts the output to the schema named `public`, and the `ORDER BY` clause sorts the rows by table name. The skill labels this query as PostgreSQL, and it is the first of the skill's schema exploration patterns, which also cover column details, table sizes and row counts.